A marketer who has only rough strategy notes and needs something presentable for a kickoff meeting can get two deliverables from Claude Cowork in roughly 10 minutes: a formatted campaign brief and a short slide deck based on it. Claude Academy teaches this workflow in its Marketing use case titled "Build a campaign brief."